**Archiving: step five of requiring approval**

Archiving sessions is the fifth and final step when an existing agent is changed to `{"type": "always_ask"}` in Claude Managed Agents on Amazon Bedrock (beta). Archive each existing session of the agent, plus each existing session of any coordinator that lists it, and start a new session to replace each one. The step is needed because an agent update doesn't reach sessions that already exist.